**Product descriptions that must paste straight into a catalog**

Generated copy bound for a catalog shouldn't open with an introductory sentence. Starting the reply on Claude's behalf is no longer available on Claude 4.6 and later models or Claude Mythos Preview, but the system prompt can say: "Respond directly without preamble. Do not start with phrases like 'Here is...', 'Based on...', etc." Alternatives are asking for the copy within XML tags, using structured outputs, or using tool calling. A post-processing step removes the rare leftover. This migration scenario is called eliminating preambles.